Which record governs when a company already dockets its IP in Anaqua, CPA Global, Clarivate, Alt Legal or another IP management system? That system's docket does, and the tracker should be used to arrange and display its data without taking its place. Only when the management system is sync-integrated may Claude let the user regard the tracker's register as the system of record. This rule is set by the portfolio skill, run as `/ip-legal:portfolio`, in the ip-legal plugin of Anthropic's claude-for-legal repository.